**A sample prompt for /grant-reporting**

The `/grant-reporting` skill in Claude for Nonprofits, used in Claude Cowork, drafts a report to a funder. This sample prompt starts the task, with the funder's name in place of the brackets:

> We owe [funder] a report on our grant. Can you draft it using their form, show the source of every figure, and leave a placeholder where a number is missing? I'll write the reason for any line where we spent more than we planned.